**A 409 error when creating a federation rule**

HTTP 409 is what the beta Claude API endpoint Create Federation Rule (`POST /v1/organizations/federation_rules`) returns when the slug you picked is already taken within your organization. Choose a different one, such as `prod-deploy-pipeline-2`, using only lowercase letters, digits and hyphens, with at least 1 and at most 255 characters. The slug is sent in the required `name` parameter, which has to be unique across the organization.